With the Resumable Messages beta enabled on a streaming Claude Messages API request, a content block can close without becoming part of the final Message `content`. Parsing the tool input of such a block, or waiting for its thinking signature, should be skipped. The way to recognize one is to check its closing `content_block_stop` event for `incomplete: true`.